A carpenter who runs a small workshop wants to see how money has moved through his business over several years, and he has no appetite for building another spreadsheet. Qonto's analyst agent, which runs on Claude inside the Qonto app, answers questions about a customer's past and present transactions. Allison Pianpanya, Staff Product Marketing Manager for Qonto's AI Lab, described one result in Anthropic's case study: "From a single conversation, one of our users was able to rebuild four years of cash flow." She said that the same user "identified tax credits, categorized grants, and got a detailed breakdown of his expenses without even opening a spreadsheet." Her account concerns one user. Qonto's review screen shows just enough for a customer to judge whether an insight's data is accurate.